Downstream analysis, regulatory submissions and integration with enterprise data systems are three reasons a lab may need its instrument data in one consistent format. Files from a cell counter, a plate reader, a spectrophotometer or a similar instrument can be standardized for those uses in Claude by means of the skill called Instrument Data to Allotrope (`instrument-data-to-allotrope`).